Settings for `web_search` and `web_fetch` in Claude Managed Agents face provider-dependent checks at create and update time, alongside the format rules for domain lists. Three things are rejected: a domain that Anthropic's crawler may not access, a `user_location.country` the search provider does not support, and a `timezone` that is not a valid IANA name. The country error message ends with `not a country the search provider supports`. The location fields sit on the `web_search` entry:

```json
{
  "type": "web_search",
  "name": "web_search",
  "enabled": true,
  "user_location": { "type": "approximate", "country": "US", "timezone": "America/Los_Angeles" }
}
```